The owner of an online furniture shop has settled on a yearly marketing total and is tempted to put every dollar into ads meant to bring in orders this month. His business partner worries that nothing would be left for building the shop's name.

The `campaign-plan` skill in Anthropic's marketing plugin (anthropics/knowledge-work-plugins) addresses the split in its guidance on the percentage-of-revenue method, which sets the marketing budget as a share of revenue: "Within the marketing budget, allocate across brand (long-term) and performance (short-term)".

The two categories cover different time horizons. Brand marketing is the long-term side and performance marketing is the short-term side, and the skill's advice is to fund both. For the furniture shop, that means the order-driving ads get part of the total and brand work gets part as well.